**When the API can't measure the image**

Sometimes the Claude API cannot establish how wide and tall an image is. If that image's block has asked not to be resized, the API refuses it, and the error says the source dimensions could not be determined, which differs from the usual text naming a downsized size. Refusing keeps one promise intact: an image that opted out of resizing is never served to a model resized, whichever mode of the server-side fallback beta is in use. The opt-out is `"oversized_image": "error"` inside the image block's `transformations` field.